A retired accountant who writes Python as a hobby likes to know what he is installing. He is considering a Claude add-on for checking his code and asks a simple question: how many pieces come with it, and does any piece run on his own laptop?

The Claude marketplace listing for MSApps Python LSP, made by MSApps, shows two items under "What's included". The first is python-lsp, a skill that tells Claude to use it when Claude needs semantic intelligence on Python source, such as type errors or go-to-definition. The second is a component named python, which is labelled "Runs on your computer". So the answer to his question is two pieces, and yes: the python component runs on the user's own machine.